A developer may send a Claude API request with caching turned on and see no saving on that first call. This is expected, because the opening request carries the full cost. The lower price appears on the calls that follow, and it applies just to the part of the prompt that was cached. This billing pattern is how prompt caching works, the feature that the `cache_control` parameter enables on `client.messages.create` in the TypeScript SDK.